Looking up a run record for every dynamic workflow error breaks when there is no run to find. Claude Managed Agents (beta) sometimes declines to start a workflow run, for example at the limit of open runs, and it reports that refusal with the same event it uses for errors in runs that do exist. In the refusal case the identifier field is `null`, meaning nothing was created. A client should test for that before indexing into its table of runs. The event in question is `workflow_run.error`, and the nullable field is `workflow_run_id`.